A municipal library consortium keeps its room-reservation portal on a server that nobody has upgraded in years, and `php -v` there reports 7.4. The developer wants Claude to write friendly confirmation messages and would rather not assemble HTTP requests by hand.

The tool for this is the Anthropic PHP SDK, Anthropic's library for reaching the Claude API from PHP code. Its style rests on three things: named parameters for optional arguments, value objects (small typed objects created with a static `with` constructor), and builder methods as an alternative way to create those objects.

The server is the obstacle. The SDK requires PHP 8.1.0 or higher, so PHP 7.4 is too old. The portal has to move to at least 8.1.0 before it can use the library, and any later PHP version also meets the requirement.